**`kill` or `pkill` mentions `systemd --user`**

*I asked Claude Code to stop a stuck dev server on my Linux box, and the `pkill` it tried came back with a message containing `is systemd --user`. I only wanted my one process gone. How do I get that done?*

Ask Claude to use the process ID of the process that you want to stop. The same fix applies whether the message came from `kill` or from `pkill`. You might write:

```text
Use the dev server's process ID to stop it.
```

If you already know the ID, include it in your request so that Claude targets exactly that process.